`Only members of your organization` (Team plan) and `Only roles with Claude Tag access` (Enterprise) are the restrictive options of Claude Tag's `Who can tag Claude` setting. Claude Tag is Claude working in Slack. Under either option, only Slack users who have connected a Claude account in your organization can use it, and on Enterprise their role must also grant Claude Tag access. On a Team plan, people from another company can sometimes still use it in a Slack Connect channel. Setting `How should Claude work in channels with guests` to `Restrict` stops Claude Tag answering there.